**How to make a first call to the Claude Code Analytics API with cURL**

The Claude Code Analytics API returns an organization's daily Claude Code usage metrics. These steps lead from an empty setup to one day of data.

1. **Make sure you have an organization.** An individual Claude Console account can't create an Admin API key. Set up an organization first on the Organization settings page of the Claude Console, at `platform.claude.com/settings/organization`.

2. **Pick a credential.** The endpoint is part of the Admin API. It accepts a Console Admin API key, an access token with the `org:admin` scope, or a personal or service account key scoped to the organization. A personal or service account key carries the permissions of its user or service account. This example uses a Console Admin API key stored in `ANTHROPIC_ADMIN_KEY`.

3. **Choose the day.** The required `starting_at` parameter is a UTC date in YYYY-MM-DD format, and the response covers that single day only.

4. **Send the request.**

```bash
curl "https://api.anthropic.com/v1/organizations/usage_report/claude_code?\
starting_at=2025-09-08&\
limit=20" \
  -H "anthropic-version: 2026-10-21" \
  -H "x-api-key: $ANTHROPIC_ADMIN_KEY"
```

The key travels in the `x-api-key` header, the `anthropic-version` header is set to `2026-10-21`, and `limit=20` asks for 20 records per page.

5. **Allow for delay.** Metrics become available with up to a 1-hour delay for consistency, so very recent Claude Code activity may not appear yet.